**Q: My understanding is that the behavioral skill in Zocks Advisor Intelligence offers both a quick read and a deeper one on a client. Is that right?**

Yes. The `client-behavioral-profile` skill in the Zocks Advisor Intelligence plugin for Claude reads one advisory client or household in two ways. The quick read is a fast temperature check that says whether the client is cooling, steady or warming. The deeper read is a full behavioral profile, which covers what motivates the client, among other things. Both readings concern a single client or household. The skill is built on Zocks' structured meeting intelligence, so it requires the Zocks MCP connection, and uploaded transcripts or other connectors cannot stand in for it.